**My Claude app passes a case on one eval run and fails it on the next, with no code change. What do I do about that?**

Model outputs vary from run to run, so repeat each prompt. The count is called reps per prompt, and repeating tightens the score estimate. It is especially worth doing on a small eval set, or whenever your budget has room for the extra runs. Choose the count deliberately instead of letting it default silently. With more than one rep, record each result as "k of N reps passed", for example "2 of 3 reps passed", rather than collapsing it to a single pass/fail.